Customers of a real-estate listing assistant occasionally receive a neighborhood summary that breaks off partway. The logs show no exception. The backend is TypeScript, uses web search, and runs the SDK's tool runner (beta), the helper that drives the tool-use loop, on an `@anthropic-ai/sdk` release older than 0.121.0.

The version explains it. When the Claude API's server-side sampling loop reaches its iteration limit, the response has `stop_reason: "pause_turn"`. Tool runner releases earlier than `@anthropic-ai/sdk` 0.121.0 (TypeScript) and `anthropic` 1.1.0 (Python) end the runner on a paused turn and return it as the final message, with no error.

On those releases, handle `pause_turn` in a manual loop: append the paused response unchanged as an assistant message, send the request again, and cap the resumes. From 0.121.0 and 1.1.0 onward, the runners resume paused turns by themselves.